Creating a Kubernetes secret is only half of delivering the agent token signing key to self-hosted Claude Managed Agents, since the server chart also needs the secret's name. The secret comes from `kubectl -n cma-server create secret generic cma-agent-identity --from-file=agent-identity/signing-key.pem`. The name `cma-agent-identity` then goes into the server chart's values file, under the agent identity value `server.agentIdentity.secretName`.